`message_stop` is the closing event of a Claude API stream. It fires one time, at the end, and means that the message is complete. Its counterpart at the other end is `message_start`, which also fires one time, arrives at the beginning and contains the message metadata. This Python SDK loop, where `client` is the SDK client, reacts to both:

```python
for event in client.messages.create(
    model="claude-opus-5-6",
    max_tokens=64000,
    messages=[{"role": "user", "content": "Write a story"}],
    stream=True,
):
    if event.type == "message_start":
        print("message began")
    elif event.type == "message_stop":
        print("message complete")
```